**GitHub authentication and remote servers**

GitHub authentication is one way to prove namespace ownership in the MCP Registry, the preview registry for Model Context Protocol servers. A server named `io.github.my-username/weather` and published this way shows that the publisher controls the `my-username` GitHub account. It does not show control of the domain that serves the server's remote URL.